A general counsel at a regional trucking company opens Monday's mail and finds three things: a letter from a former supplier demanding payment, a notice telling the company to keep certain records, and a letter ordering it to stop using a slogan. She wants one place for all of it.

The Litigation Counsel Plugin (`litigation-legal`) in Anthropic's GitHub repository anthropics/claude-for-legal gives her the `inbound/` folder. It holds triage and response work for legal correspondence that arrives from the outside world: demand letters received, subpoenas served on the company, regulator inquiries, preservation demands, and cease-and-desist letters aimed at the company. Her payment demand, preservation demand and cease-and-desist letter all belong there. Triage here means an analysis of each item's scope, merit, options and recommendation, and in this plugin every output is a draft for attorney review.